An organization managing Claude Code costs may want spend shown by cost code rather than only by user or model. On eligible Claude Enterprise plans, the feature that provides this is project tags. Since eligibility is a condition, an Enterprise plan alone doesn't guarantee it. Details are in the Claude Help Center under "Track spend by cost code with project tags".